The keys are entered and limited to `GET` requests, yet the marketing team at Rafael's plant-delivery company still can't get Amplitude numbers from Claude in their channel. Rafael added the Amplitude connector to a new Claude Tag bundle and stopped there.

A new bundle applies nowhere until places are added to it. On the bundle's page, Rafael does the following:

1. Under **Where it applies**, click **Add place**.
2. Choose a workspace or channel under **Where**, and click **Add**.
3. Click **Save changes** to save the places.

The bundle applies in the chosen place and in every channel beneath it, so choosing a workspace reaches the channels under that workspace. Read access includes raw event export and individual users' event streams, so Rafael picks only places whose members may see that data.